**Turning safeguards retention on or off under zero data retention**

An organization with zero data retention switches on retention of safeguards data for a Claude API Workspace by changing the storage setting to `external`. It switches retention off with `none`, which also detaches the External Storage attached to that setting. Moving to `internal` is done through the Console and not through the API for these organizations. The setting involved is `safeguards_storage`, inside `inference_data_privacy` in the beta Update Workspace method (`POST /v1/organizations/workspaces/{workspace_id}`), sent with `efs-2026-10-01` in the `anthropic-beta` header.